A team prototyped an inventory-reconciliation agent on the Claude API and is now moving it to its cloud provider's Claude offering. The key they generated in the Claude Console for their tool-running process no longer works.

That key is an environment key, which authenticates a self-hosted sandbox worker (the process on your infrastructure that runs the agent's tool calls) to its queue in Claude Managed Agents (beta). Console-generated environment keys don't work on Claude Platform on AWS or on Claude Models on Google Cloud (Anthropic managed). On those two platforms the worker authenticates with the platform's own credentials: AWS IAM (SigV4) or an AWS Console API key on AWS, and Google Cloud credentials on Google Cloud. The change also covers the developers' laptops. Calls made from their own machines, such as creating sessions or reading queue stats, use the platform's credentials in place of a Claude API key.